A freelance developer is building a booking site for yoga teachers in Vue and wants live classes to play inside it. Before designing anything, she would like a working starter project from Zoom itself rather than a stranger's tutorial.

The Zoom plugin for Claude, kept under `partner-built/zoom-plugin` in the GitHub repository anthropics/knowledge-work-plugins, points to one. Its Video SDK web guide on framework integrations names `zoom/videosdk-vue-nuxt-quickstart` as the official quickstart repository for Vue 3 and Nuxt 3. The branch listed for it is `main`.

The address is https://github.com/zoom/videosdk-vue-nuxt-quickstart. One repository is given for both frameworks, so her starting point stays the same whether she builds on plain Vue 3 or on Nuxt 3.